**Who looks at monitoring results if we stay on Anthropic-managed storage?**

*Our Claude Platform workspace isn't on Enterprise Frontier Safeguards. Do humans ever get involved?*

They can, depending on one setting. On Anthropic-managed storage, where Anthropic keeps encrypted copies of the workspace's prompts and responses, automated safety monitoring checks traffic for misuse without a person seeing the content at that step. If Anthropic Human Review is turned on, a small, specialized team at Anthropic can then review what the monitoring finds. On Claude Platform, Enterprise Data Controls let you turn Anthropic Human Review off while staying on Anthropic-managed storage, and a change takes up to 2 hours to apply. Enterprise Frontier Safeguards, which is in beta, differs: it uses storage you own, and Anthropic Human Review is always off there.